**When people ignore the update prompt for weeks**

Samir distributes Claude Desktop versions himself at a logistics company, and dispatchers leave the app open for days without touching the update prompt. He has been messaging them one at a time to ask for a restart.

Claude Desktop can do the restart itself. In a third-party (3P) deployment with `disableAutoUpdates` set, an open app that finds a newer installed version shows **Relaunch to update**. Setting `installedUpdateEnforcementEnabled` to `true` makes the app restart itself when nobody clicks that prompt. The restart is off by default, which is why Samir's devices have waited indefinitely. He puts the key in the same place as `disableAutoUpdates`, and only after the devices have a version that supports it. A second key, `installedUpdateEnforcementHours`, controls how long the app waits. On Windows, the restart covers installs from the `.msix` package.